Mechanics at a bicycle-repair chain ask a shop-floor assistant about solvents and battery packs. It runs Claude on Microsoft Foundry through the quick-reply variant of a model. For questions that Claude declines, the developer plans a backup and wonders whether its name should end in `-fast` like the main one.

It shouldn't. Fast mode on Microsoft Foundry has model IDs of its own, so speed is tied to the name you call. For each fallback, meaning each model that takes over after a refusal, name a deployment of a different model and leave `-fast` off.

The rule covers two ways of falling back: client-side fallback, where the SDK's refusal fallback middleware resends the refused request, and a retry that you code yourself. In both, check that the backup is another model and that its name has no `-fast`.